Zanele Costa, a freelance developer on a Max plan, comes back to a long Claude Code conversation she left inactive. She worries that picking it up again will eat a large part of her usage for the afternoon.

Since version 2.1.304, Claude Code warns about this on Pro and Max plans. When resuming an inactive conversation would use a noticeable share of the 5-hour usage limit, a warning appears with two choices. She can resume anyway, or she can start a new conversation. Starting fresh doesn't cut her off from the earlier work: in the new conversation, Claude can look up the previous one if she refers to it. So Zanele can open a new session and mention the old one when she needs something from it.